# Handover note to a new teammate working on our agents

Welcome aboard. Our agents run on Claude Managed Agents, which is in beta (header `managed-agents-2026-04-01`), and much of what makes them useful comes from skills, so here is what you need in your first week.

Think of a skill as expertise stored in files: workflows, context, and best practices that an agent can reuse. It turns a generalist into a specialist. The price is a modest slice of the session's context window per skill, spent on instructions and metadata.

You will meet skills in two places. Most sit in the agent's `skills` array (`Skills` if you work in C# or Go), and those are either pre-built by Anthropic or custom ones that we wrote and uploaded to our workspace. Others load from a GitHub repository mounted on the session. Repository skills are agent instructions loaded without a review step, so mount only repositories we trust.

When someone asks for slide decks or spreadsheets, reach for the pre-built set. It covers `pptx`, `xlsx`, `docx`, and `pdf`, and it is present in every workspace with nothing to create. A deck-building agent needs only this entry:

```json
{"type": "anthropic", "skill_id": "pptx"}
```

Please resist attaching all four by habit. A session's sandbox starts more slowly as more skills are mounted, so each agent gets only what its task calls for.

One last point concerns storage. Sessions are stateful, and a transcript stays until somebody deletes it. The feature is not eligible for zero data retention (ZDR), apart from self-hosted Managed Agents under Legacy ZDR.